**Comparison: the three nf-core pipelines in the nextflow-development skill**

The nextflow-development skill belongs to the bio-research plugin in Anthropic's knowledge-work-plugins repository. Its disclaimer calls it a prototype example that shows how to integrate nf-core bioinformatics pipelines into Claude Code for automated analysis workflows. Three pipelines are supported in the current implementation, and the skill presents them as a foundation that enables the community to expand support to the full set of nf-core pipelines.

The three differ in their goal, in the option confirmed with the user before a run, and in where the key results land under the `results` output directory.

| Pipeline | Goal | Option to confirm | Key outputs |
|---|---|---|---|
| rnaseq | Gene expression | Aligner | Gene counts: `results/star_salmon/salmon.merged.gene_counts.tsv`; TPM values: `results/star_salmon/salmon.merged.gene_tpm.tsv` |
| sarek | Variant calling | Tools | VCF files: `results/variant_calling/*/`; BAM files: `results/preprocessing/recalibrated/` |
| atacseq | Chromatin accessibility | read_length | Peak calls: `results/macs2/narrowPeak/`; coverage tracks: `results/bwa/mergedLibrary/bigwig/` |

For rnaseq the skill points to two specific TSV files, while for sarek and atacseq it points to directories, two for each pipeline.

The options also differ in kind. With sarek the choice follows the type of variant: mutect2 is the tool for somatic calling and haplotypecaller is the tool for germline calling. With atacseq the choice is a number, since read_length takes 50, 75, 100 or 150.